**I write Claude Code plugins. Can I validate and tag a release without dropping to the shell? `/plugin tag` just printed usage text at me.**

Both are available in an interactive terminal session:

```text
/plugin validate <path>
/plugin tag [path] [--push] [--dry-run] [--force]
```

The first shows the validation result inline. The second creates the release tag the same way the shell command `claude plugin tag` does.

The usage text points to something in your arguments. `/plugin tag` recognizes `--push`, `--dry-run`, and `--force` (short form `-f`). Any flag outside that set, or an extra argument, makes Claude Code print usage instead of creating the tag.